The developer of a furniture store's product Q&A widget turned on prompt caching for a large catalog prompt and has been guessing whether it works by timing replies with a stopwatch.

The Claude API reports cache activity directly. Three fields inside the response's `usage` object show it: `cache_creation_input_tokens` for tokens written to a new cache entry, `cache_read_input_tokens` for tokens retrieved from cache, and `input_tokens` for those after the last cache breakpoint, the point where the cached part of the prompt ends.

With the Python SDK, where `catalog` holds the catalog text:

```python
client = anthropic.Anthropic()
response = client.messages.create(
    model="claude-opus-5-6",
    max_tokens=1024,
    cache_control={"type": "ephemeral"},
    system=catalog,
    messages=[{"role": "user", "content": "Which sofas come in green?"}],
)
print(response.usage.model_dump_json())
```

If the widget streams its replies, the same three fields appear within `usage` in the `message_start` event, so logging code should read them there.